Moving a saved conversation from one account to an unrelated, unlinked account had a limit on two Claude Platform models released November 9, 2026. Part of their output functioned only in the producing account and in accounts linked to it. The restricted output was the thinking blocks, and the models were Claude Mythos 5.2 and Claude Fable 5.2.